Dana has just been made responsible for her agency's whole Claude for Government deployment. Several teams use the service, and she has been keeping a spreadsheet of who signs in how, which team has how many seats, and how much each one may spend. She wants one place to control all of that instead of chasing each team lead.

That place is the tenant admin portal. A tenant is the agency's overall deployment, and tenant administrators use the portal to manage what applies across every team using the service: identity and sign-in, the routing of users into organizations, seats, spend caps, and tenant-wide product settings. Each concern has its own page, such as Identity and access, Seats, Billing, and Config. Dana needs to be a tenant administrator to open it, which means being on the list kept on the portal's Admins page.